**How to Follow a root-cause-capa Run in Claude for Manufacturing**

The `root-cause-capa` skill in the Claude for Manufacturing plugin takes an NCR (nonconformance report) and produces ranked candidate causes and a drafted 8D, the eight-discipline corrective action report. Use this sequence to check a run against the skill's instructions to Claude.

1. **Check the NCR.** If its cited requirement is missing, the skill blocks and points back to the `ncr-writeup` skill.

2. **At Step 1, confirm time alignment.** The file `reference/time-alignment.md` is always loaded, because this is the highest-risk step. Misaligned timestamps across systems must be detected and correlation refused, since a confidently stated spurious correlation is worse than no answer. Expect non-time-dependent analysis to run anyway, with the output saying which is which.

3. **At Step 2, review the computed checks.** `reference/pattern-checks.md` covers the four of them. For a subjective finding with no measured characteristic, the SPC (statistical process control) check cannot run, so Claude should skip it and say why instead of substituting an impression.

4. **At Steps 3 to 5, read the candidates and the 8D.** `reference/8d-and-candidates.md` covers causal chains, ranking and the eight disciplines. Without the plant's 8D template, look for the standard eight-discipline structure and a flag that the controlled template was not available.

5. **At Step 6, look for the timestamp.** Chain 5 of the plugin measures escape detected, then supplier-caused determination, then RFQ (request for quotation) issued. The skill stamps the middle moment when the supplier-caused flag is raised for approval. The stamp is easily omitted and cannot be rebuilt later, and its absence merges investigation time with the sourcing handoff.

6. **At Step 7, review the redaction diff.** `reference/redaction.md` is loaded for it.